A hotel chain's concierge chat was prototyped on Microsoft Foundry (hosted on Anthropic) with Claude Opus 5.6, with the SDK retrying declined questions on another model. Production will run on Microsoft Foundry (hosted on Azure), and the developer assumes the same setup will carry over.

The retry feature is client-side fallback, SDK middleware that sends a refused Messages API request to the next model you list. Its model support depends on where Foundry is hosted. On Microsoft Foundry (hosted on Azure), it is in beta only for Claude Opus 5.5, Opus 5, Sonnet 5.6, Sonnet 5.5, and Haiku 5.5.

The list for Microsoft Foundry (hosted on Anthropic) is longer, adding Claude Opus 5.6, Fable 5.2, Fable 5.1, Fable 5, Mythos 5.2, Mythos 5.1, and Mythos 5. To keep the feature on the Azure-hosted deployment, the concierge should move to one of the five supported models, such as Claude Opus 5.5.